An interior-design studio edits its mood-board agent from an internal form. A designer leaves the form open over lunch, a colleague saves a change in the meantime, and the designer's save then fails. The developer considers matching words in the error text to show a "reload first" prompt.

The status code is the thing to test. In Claude Managed Agents (beta), a request that conflicts with a resource's current state gets HTTP 409 with the error type `conflict_error`. Updating an agent with a stale `version` is one such case. The wording of `message` can change, so conflict detection should never depend on it.

In TypeScript, with the HTTP status in `status`:

```ts
if (status === 409) {
  showReloadPrompt();
}
```

Here `showReloadPrompt` is the studio's own function. On reload, the form can fetch the agent again with `client.beta.agents.retrieve`.